A real estate analyst collects rental listings and has two recurring complaints about scraping. The output often arrives as a block of text he has to reorganize by hand, and some pages are hard to get content from at all.

The Web Expert skill in the Nimble plugin for Claude, which handles one-off fetches and live research, speaks to both. It returns results as structured data tables, so the listings come back in tabular form. For difficult pages, it applies automatic render-tier escalation: it moves up to a higher rendering tier by itself, and he does not have to request the change. To use it, he gives Claude the listing page's URL and asks it to scrape the listings.